# Stopping an MCP task: the cloud compared with the terminal

When an MCP server answers a tool call with a task, the job runs on the server. The way to stop it depends on where the task started.

## Cloud sessions and claude.ai chats

In a Claude Code cloud session or a claude.ai chat, you check on a task or stop it by asking Claude in the conversation that started it, with a message such as `stop the export task`. A claude.ai chat on a computer offers a second route: hover over the tool call that started the task and select **Stop** if it appears. Neither route guarantees that the work ends, since the server may still finish the job. Ask Claude to check afterward, and if the job still runs, look for a cancel option in the server's other tools or in the service that runs it.

## Interactive terminal sessions where Claude waits

Two environment variables, which can go in the `env` block of `settings.json`, make Claude wait in an interactive Claude Code terminal session. With `CLAUDE_CODE_MCP_AUTO_BACKGROUND_MS` set to `0`, Claude waits for every MCP tool call until it ends. The second variable makes Claude wait for a task's result:

```json
{
  "env": {
    "CLAUDE_CODE_DISABLE_MCP_TASK_BACKGROUND": "1"
  }
}
```

With this one, the call moves to a background task after two minutes by default while automatic backgrounding is on. Remain in the session until the call ends, because its result is lost when you exit or background the session.

While Claude waits, `Esc` ends the call, and Claude Code asks the server to cancel the task. Reaching the wall-clock limit or the idle timeout, two of the tool call time limits, has the same effect.